SDK versions released before August 26, 2026, carry a risk for the Claude tool runner (beta). They can run the tool calls of a turn that ended with `schema_enforcement_failed`, including a call that was never finished. That stop reason, which applies on models later than Claude 5.5, means the response didn't match your schema, and the runner's normal behavior is to leave such a turn's calls unexecuted. The fix is to use the latest version of your SDK.